Anthropic's article "How to evaluate new models" advises re-testing every effort level when a new model lands. Effort settings determine how much a model reasons, checks, and explores before it answers. Since more effort often equals more tokens, the article says that finding the right default setting for one's work is how a team balances quality and cost.